# Two contrasting IAM policies for Claude Platform on AWS

An IAM statement has three main parts: an effect, a list of actions and a resource. Two standard policies for Claude Platform on AWS, whose actions carry the prefix `aws-external-anthropic`, differ in all three.

The first subtracts capabilities from one workspace:

```json
{
  "Version": "2012-10-17",
  "Statement": [
    {
      "Effect": "Deny",
      "Action": [
        "aws-external-anthropic:CreateBatchInference",
        "aws-external-anthropic:CreateFile"
      ],
      "Resource": "arn:aws:aws-external-anthropic:us-west-2:123456789012:workspace/wrkspc_01AbCdEf23GhIj"
    }
  ]
}
```

It suits a workspace that processes Zero Data Retention (ZDR) data, meaning data that must not persist server-side. Batch submission and file upload are stopped there, and synchronous inference is untouched. Only creation is blocked: the remaining file and batch actions are outside this statement. It also grants nothing, so it is attached together with an Allow policy such as `AnthropicInferenceAccess`.

The second adds capabilities across the account:

```json
{
  "Version": "2012-10-17",
  "Statement": [
    {
      "Effect": "Allow",
      "Action": [
        "aws-external-anthropic:CreateWorkspace",
        "aws-external-anthropic:GetWorkspace",
        "aws-external-anthropic:ListWorkspaces",
        "aws-external-anthropic:UpdateWorkspace",
        "aws-external-anthropic:ArchiveWorkspace"
      ],
      "Resource": "*"
    }
  ]
}
```

This is the provisioning policy for a CI/CD role that creates and manages workspaces and has no inference permissions.

The `Resource` lines differ because the purposes and the actions differ. The lockdown targets one specific workspace, and the ARN identifies it by region, account ID and tagged workspace ID (`wrkspc_...`). The provisioning policy includes `CreateWorkspace` and `ListWorkspaces`, which are account-scoped. A workspace ARN has no effect on those two operations, which is why the statement uses `"*"`.